**A third way for Claude to browse**

People on a Pro, Max, or Ultra plan may find that Claude has more browsing options than the two usually compared, which are Claude Desktop's built-in browser and the Claude in Chrome extension. The possible third option on those plans is called the cloud browser, and it's in beta.